**Will this Managed Agents environment config be accepted? `"packages": {"npm": ["express"]}` together with `"networking": {"type": "limited"}`.**

It won't. The Claude Managed Agents API (beta) rejects that create request with a 400 error, because a cloud environment that combines `packages` with `limited` networking must also set `allow_package_managers` to `true`. The flag defaults to `false`, and it belongs inside `networking`. Listing the registry hosts in `allowed_hosts` does not get around the check. The corrected Python version:

```python
environment = client.beta.environments.create(
    name="node-tools",
    config={
        "type": "cloud",
        "packages": {"npm": ["express"]},
        "networking": {"type": "limited", "allow_package_managers": True},
    },
)
```

Whenever you add `packages` to a `limited` environment, add the flag in the same change.